**Two of us disagree: for a self-hosted Claude Managed Agents environment, should the worker be the SDK class or the `ant` command?**

Check what the agent needs. In a self-hosted environment the worker is the process on your infrastructure that polls Anthropic's work queue and executes tool calls. The primary way to run it is the SDK's `EnvironmentWorker`. The alternative is one CLI command, `ant beta:worker poll`.

The CLI worker has two limits. Its toolset is fixed at `bash`, `read`, `write`, `edit`, `glob` and `grep`, and it does not mount memory stores. If the agent uses custom tools, or sessions attach memory stores, the SDK worker has to execute the session. When the built-in tools suffice and no memory store is attached, the CLI worker covers the job.